If the error text that the model receives from a tool is a Python `repr()` string, and the same failure appears in the logs, the tool function raised a plain exception. The Anthropic Python SDK handles non-`ToolError` exceptions from tools, such as those defined with `@beta_tool`, in exactly that way. A developer who wants to choose the message, or to include structured content, raises `ToolError` instead:

```py
from anthropic.lib.tools import ToolError

raise ToolError(f"Invalid URL: {url}")
```

With a browser or computer toolset, only the text blocks in that `ToolError` are sent.